**Q: We've been burned by problems that never became a formal incident and so never reached the next shift. Does the On-Call Kit's handoff do anything to catch those?**

Yes. After gathering the week's pages, alerts, code changes, metrics, lessons and incident histories, the `handoff` skill in Anthropic's On-Call Kit has Claude cross-reference them and look for items missing their expected counterpart. The skill calls these orphans and gives three examples: an alert with no thread, an entry in `lessons.md` with no incident, and a metric trending wrong with no alert.

According to the skill, these orphans are usually the "watch this week" items, meaning the things the handoff message flags as most likely to page the incoming on-call.